A support queue that fills with similar questions, must be covered at every hour, or surges without warning shows the patterns that point toward automation. Claude can take the repetitive questions so that people work on harder issues, it can cover all hours where continuous human staffing may be costly and challenging, and it can absorb a spike with no extra hiring or training. Anthropic lists these patterns among its key indicators for employing an LLM (large language model) such as Claude in part of a support process.